**Can an MCP tool's `inputSchema` be `null`?**

No: `null` is not an allowed value for the `inputSchema` of a Model Context Protocol (MCP) tool, and that includes a tool with no parameters, which needs a valid schema instead. Any schema embedded in an MCP message also has to be valid under the JSON Schema version it declares through `$schema`, or under 2020-12 if it declares none. Both MUST-level rules come from SEP-1613 (created 2025-10-06), whose text does not reflect protocol changes made after it was finalized.